**Comparing rounds at a glance in a Claude API eval hillclimb**

*We've run several rounds of changes to our Claude app, and I'm writing an HTML results page to sit alongside `report.html`. What goes in the overview so a reviewer can pick the winner?*

Lead with the variants, meaning the baseline and each changed version you tried. Give every variant one row holding a one-line description of its change, its held-out score together with the interval, its train score, and the same guardrail and cost columns that the hillclimb status table uses. Mark the best variant so the reviewer doesn't have to hunt for it. The per-case detail comes after this table, not before it. Have your script compute these figures from the run files rather than typing them in.